An owner who is winding down Enterprise Frontier Safeguards (EFS) storage in Amazon S3 will still find the bucket in the AWS account after cutting Anthropic off, together with its policy, its lifecycle rules, its KMS key and the retained data. Clearing that data is a separate job that falls to the owner. The step that removes Anthropic's access is deleting the CloudFormation stack, and it should come only after reading "Stop using your bucket" in the documentation.